**Is `browser_state` only for tab commands, or can a click or `navigate` result include one too?**

Other results can include one. The Claude API's browser use tool (`browser_toolset_20260801`) has two rules for this block, which reports tab state such as titles and URLs.

For the tab-management members `new_tab`, `switch_tab`, `close_tab`, and `list_tabs`, a successful result is exactly one `browser_state` block, with no text or image beside it. For every other member, the block is an optional addition to the result's text or image. A `key` call that presses Enter and loads a results page, for example, returns its text acknowledgment plus a `browser_state` block with the tab's updated URL.